**Why the contents of `~/.claude.json` may not be in effect**

If what you have in `~/.claude.json` seems to be ignored by Claude Code, see whether `~/.claude/.config.json` also exists. That file carries an older name for `.claude.json`. When Claude Code finds both and uses `.config.json`, it tells you with a message beginning `Two Claude Code config files exist`, in which the file listed first is the active one and the second doesn't apply. You keep seeing the message until only one of the pair remains.